From the claude.ai admin console, Beatriz sent her publishing house's Claude Code settings to all staff, pointing them at a folder that holds the company's policy add-on. The folder doesn't exist on anyone's laptop, and she considers asking each editor to copy it into their home directory.

The add-on is a mod, a plugin that runs code inside Claude Code, and the folder is a directory marketplace. Managed settings delivered from the admin console can carry the keys, such as `extraKnownMarketplaces`, but they can't put the directory on a machine.

Beatriz should have device management copy the marketplace directory to the same path on every machine, for example `/opt/acme/claude-plugins`. The directory and every directory above it should be writable only by an administrator, as the managed settings file is, because anyone who can write there can rewrite the mod.